**Q: With Zoom's Component View (`ZoomMtgEmbedded`), I assume the password and email fields have to be sent on every `client.join()` call. Correct?**

No. In Zoom Meeting SDK Web Component View, those two belong to a group of four authentication parameters that are each required only under a particular condition. The Component View skill in the partner-built Zoom plugin (anthropics/knowledge-work-plugins) gives all four as strings:

| Parameter | Required when | Value |
|---|---|---|
| `password` | The meeting has a password set | Meeting password |
| `zak` | Starting as host | Host's ZAK token |
| `tk` | Registration | Registrant token |
| `userEmail` | Webinars | User email |

Watch the spelling of `password`: the skill warns that this parameter name is written entirely in lowercase.